Two tabs appear when Chromium is shown on screen: a blank one that Chromium opens at start-up and the one the example driver operates in. Setting `HEADLESS` to `0` is what makes the browser visible. Choosing the model is done with `MODEL`, and picking a particular Chromium binary is done with `CHROME_PATH`. All three are environment variables of the Browser Toolset Quickstart in the anthropics/claude-quickstarts repository.